Consider a Claude API request that asks for flights to Tokyo and defines a `search_flights` tool. With zero data retention in effect, neither the user's question nor Claude's output is stored. What gets cached is the tool's JSON schema alone, for up to 24 hours after its last use. That is the data handling for strict tool use, which the request invokes by marking the tool `strict: true`. Restrictions apply to Covered Models, because the eligibility is qualified.